**Max screenshot size for `computer_toolset_20260801`? Still 1,568 px?**

No, that figure belongs to earlier models. Claude Opus 4.7 and later models, a group that includes every model supporting the `computer_toolset_20260801` computer use toolset, accept up to 2,576 pixels on the long edge and 4,784 visual tokens in total. Visual tokens are counted as `⌈width / 28⌉ × ⌈height / 28⌉`, and the cap corresponds to approximately 3.75 megapixels.

For these high-resolution-tier models, size against the token count rather than a pixel total. In Python:

```python
import math

def visual_tokens(width, height):
    return math.ceil(width / 28) * math.ceil(height / 28)
```

A 1920x1080 screenshot comes to 69 × 39 = 2,691 visual tokens, which fits. Check both the long edge and the token count before returning an image to the Claude API.